**`processed_at`: three outcomes for an incoming event (Managed Agents, Python)**

`processed_at` tells a processed Claude Managed Agents event from a queued one, and the reference tool loop branches on it:

```python
if event.processed_at:
    seen.add(event.id)
elif event.type == "user.tool_confirmation":
    return
```

With the field set, the ID joins `seen`, the set of already handled events, and the event is applied. Without it, a `user.tool_confirmation` is ignored, since the server can still drop it. Any other unprocessed event is applied right away but stays out of `seen`. The loop targets the beta sessions API on Python 3.11+ with `anthropic` 2.19.0+.